**Fallback answers, unseen overwrites and MCP input requests in VS Code**

An MCP server's request for input that the Claude Code panel in VS Code could not display used to be declined without a word; it now produces a notice. Overwriting a file the editor is unable to show is flagged in both the diff tab and the permission prompt, and a reply from a fallback model is noted in the conversation. These messages came with Claude Code version 2.1.333 on November 30, 2026.